**Ordering the first steps of a scripted S3 setup**

Which comes first when scripting Enterprise Frontier Safeguards (EFS, beta) customer-owned storage: creating the Amazon S3 bucket, or telling Anthropic about it? Telling Anthropic is allowed to come first. Your setup file, which an Organization Admin gets from the Claude Console, is filled in from bucket details that Anthropic already has on record, and those details can describe a bucket that is only planned. The Admin API step that supplies them is called registering your bucket.